**Q: So Runway Agent's benefit is basically just saving time, right?**

That covers only part of it. Anthropic's Runway case study says time saved is one piece of the change brought by Runway Agent, the creative agent that uses Claude as its reasoning layer. The other piece is cost: a finished piece costs far less to produce, so teams can take on creative work that was out of reach before. The case study describes the earlier limit as well. Even skilled teams often made one hero asset and stopped, because the budget ran out before they could reach new sizes, languages or markets.